To register an HTTPS URL where Anthropic should deliver events for a whole organization, a developer creates an organization webhook endpoint through the Claude API. The call uses the POST method against `https://api.anthropic.com/v1/organizations/webhooks`. Because organization webhook endpoints are a beta feature, the `anthropic-beta` header has to contain the value `webhooks-2026-10-07`, or the request returns `404`. Organizations that have HIPAA readiness enabled cannot use the feature, and others must wait until Anthropic has turned it on for them. The operation is called Create Organization Webhook Endpoint.